Code comments explain every field of a paint-estimate class in a home renovation app written in Java, and the developer wonders how to get that explanation in front of Claude when the class is offered as something to call.

With the beta tool runner in the Claude Java SDK, which runs tools automatically when Claude requests them, the descriptions come from two Jackson annotations on the input class. `@JsonClassDescription` on the class supplies the tool description. `@JsonPropertyDescription` on each public field supplies that parameter's description, as in `@JsonPropertyDescription("First number") public double a;`.

```java
import com.fasterxml.jackson.annotation.JsonClassDescription;
import com.fasterxml.jackson.annotation.JsonPropertyDescription;

@JsonClassDescription("Estimate liters of paint for a wall")
static class EstimatePaint {
    @JsonPropertyDescription("Wall width in meters")
    public double width;

    @JsonPropertyDescription("Wall height in meters")
    public double height;
}
```

The class is then passed to `BetaRunnableTool.of(...)`, and the SDK builds the JSON schema with these descriptions included.